**As I understand it, a Zoom Cobrowse SDK session can be paused and picked up again, separately from ending it. Correct?**

Correct. According to the Cobrowse SDK features reference in the partner-built Zoom plugin for Claude, a `ZoomCobrowse` instance has three methods for session control. With the instance stored in a variable named `cobrowse`, a session is paused and later resumed like this:

```javascript
cobrowse.pause();
cobrowse.resume();
```

Ending the session is a different call:

```javascript
cobrowse.endSession();
```

All three methods are called on the instance itself, and the reference shows each without arguments. The naming is slightly uneven: the ending method includes the word "Session", while `pause()` and `resume()` do not.